The result at no more than today's cost, one of two results from a measured latency search on a Claude API workload, shows how much speed the tested changes give with no money added. It is the fastest eligible configuration whose cost per task does not exceed the baseline's, the baseline being the current setup. Its partner is the fastest eligible configuration within the user's cost limit. Reading the two side by side, the gap between them is what the extra dollars buy.